"Tool calls as text" is an artifact that Claude Opus 5 occasionally produces when thinking is disabled. The model writes the call into its user-facing text where it should have emitted a structured `tool_use` block, the content block that represents a tool call. The turn ends normally, yet the call is never run. In an agentic loop the leaked text remains in the conversation history, so subsequent turns are affected too. Tool-heavy workloads such as search see this most often.